**Newfront**

Newfront is a modern insurance brokerage and the subject of an Anthropic case study titled "Newfront modernizes insurance experiences with Claude." According to Anthropic's summary of that case study, Newfront uses Claude in two ways: to automate tedious insurance tasks, and to provide instant support to its 20% market share of US unicorn startups.